If some researcher agents sent out during a Claude Security plugin scan never come back, the report must not take credit for their reading. The trigger is `coverage.researchersReturned` falling below `coverage.researchersDispatched`. The report then gives the number that did not return and credits only `coverage.returnedReadings` in any account of what was read, including "What was verified". Each absence is explained only by its recorded reason, quoted, either one entry at a time or, past 10 entries, grouped by reason, all taken from `coverage.lostResearchers`.